`dependencies` in a Claude Code plugin manifest (`.claude-plugin/plugin.json`) is an array of the plugins that must be enabled for this plugin to work. An entry takes one of three forms: `"name"`, `"name@marketplace"`, or the object `{ "name": "...", "marketplace": "...", "version": "..." }`. A bare name, with no marketplace given, resolves against the marketplace of the plugin that declares it.

```json
{
  "name": "deploy-tools",
  "dependencies": ["secrets-vault"]
}
```